A student whose current classes have changed, or who wants different outline preferences or another learning style, does not have to repeat the Law Student plugin's full cold-start interview (its about-you interview and intake of study materials). The Claude marketplace listing describes a guided way to alter a single item in the law-student study profile instead. The skill that does this is named `customize`.